Devon marked his agent's record-deleting tool as `always_ask`, expecting each call to reach his `canUseTool` callback for a decision. In auto mode, a deletion was approved without the callback deciding it.

The missing piece is the `destructiveHint` annotation, which says a tool may perform destructive updates. In the TypeScript Agent SDK, any tool marked `always_ask` needs `destructiveHint: true` set explicitly. Otherwise the auto mode classifier can approve that tool's calls in place of the `canUseTool` callback.

Devon had left the field out because the MCP specification's default is `true`. That isn't enough: Claude Code treats an unset `destructiveHint` as `false` when it handles `always_ask` calls. He fixes it in the last argument of `tool()`:

```typescript
{ annotations: { destructiveHint: true } }
```

He then repeats the change on every other tool he has marked `always_ask`.